Mariana runs product for a small meal-planning app. Her team keeps its usage data in PostHog, and she spends much of her day talking to Claude about roadmap decisions. She would like to ask about that data in the same conversation, in ordinary sentences.

The PostHog connector covers this case. It is listed on the Claude marketplace at claude.com, where its one-line description reads "Query, analyze, and manage your PostHog insights". The longer description says that it connects to PostHog and lets a user work with product data through natural conversation.

To set it up, Mariana goes to https://claude.com/marketplace/plugins/posthog-connector and selects "Add to Claude", an option that opens in a new tab. According to the listing, she can then query, analyze, and manage her PostHog insights by conversing with Claude.